**Is a memory store a black box once the agent starts writing to it, or can changes be traced afterwards?**

Changes are traceable. A memory store in Claude Managed Agents is a workspace-scoped collection of small text files, called memories, that persists across sessions. Whenever a memory is created, updated or deleted, the platform produces a memory version: an immutable snapshot with an ID beginning `memver_`. Those snapshots form an audit trail of the store, and they also support point-in-time rollback when a memory has changed for the worse. In the Python SDK they are reached through `client.beta.memory_stores.memory_versions`. Memory stores are in public beta under the `agent-memory-2026-07-22` beta header, which the SDK sets for you on every `client.beta.memory_stores.*` call.